**I assumed Claude Code's 5-minute streaming idle cutoff applies to every provider by default. Is that right?**

No, the default depends on the provider. The cutoff is the body idle timeout, which aborts a streaming model response after 5 minutes with no bytes arriving. When `API_FORCE_IDLE_TIMEOUT` is unset, it is active everywhere except in three cases:

- the direct Anthropic API
- Claude Platform on AWS
- Amazon Bedrock with `CLAUDE_ENABLE_BYTE_WATCHDOG_BEDROCK=1` set

Amazon Bedrock without that variable isn't among the exceptions, so the timeout is active there. To keep it on regardless of provider, set `API_FORCE_IDLE_TIMEOUT` to `1`; to turn it off, use `0`. The stream watchdogs are a separate mechanism and still abort a long silent pause when the value is `0`.